The head of tooling at a small game studio trusts her programmers and wants the Claude Code plugins they install to be able to approve calls that the studio's deny rules would block. At present the built-in `sec-default` mod holds those rules over any such plugin.

An organization can lift this by saying so in managed settings, under the mod's own options:

```json
{
  "pluginConfigs": {
    "cc-plugin-sec-default@builtin": {
      "options": { "allowModsToOverrideDenyRules": true }
    }
  }
}
```

The option is wider than its name: it lets people's plugins override deny rules and everything else that `sec-default` holds along with them, such as held asks. Only the literal `true` counts, so any other value leaves the rules holding. The mod reads the option from the managed source alone, so it must be placed there.